A furniture retailer's engineer is building an assembly-instructions helper and wants her terminal commands to reach Claude through the company's Amazon setup. She exported a region and nothing changed.

Claude Platform on AWS works with the `ant` CLI from version 1.42.0, and `ant apply` needs a newer version. `AWS_REGION` by itself does not select AWS. Selection comes from the workspace ID, the `--aws-region` flag, or an AWS API key. She can set both variables or pass the two flags:

```sh
export AWS_REGION=<region>
export ANTHROPIC_AWS_WORKSPACE_ID=<workspace-id>
ant models list

# or
ant --aws-region <region> --aws-workspace-id <workspace-id> models list
```

Commands then go to the AWS gateway, provided no higher-ranked credential such as `ANTHROPIC_API_KEY` is set. `ant auth status` confirms that AWS is active. `ant beta:worker` is the exception and does not read these settings.